# What Claude for M365 records about edits and scripts in Word and Excel

Claude for M365, the set of Claude add-ins for Microsoft Office apps, describes failed edits and tool calls with fixed labels instead of free text. Word and Excel illustrate two different routes.

Word uses metrics, which are counts sent to Anthropic. If Word refuses a change made through Claude's text or list editing tools, or refuses one of Claude's suggestions, the add-in compares Word's error message with a fixed list of sentences and error codes and reports which entry matched. An unmatched message is reported only as a message, or an error code, that isn't on the list. The wording itself is never included, and edits made by running a script aren't counted this way. Because Word translates its messages, a matched sentence reveals that they are in English.

For an edit to a list, the metric counting Claude's edits also gives the language of Office's menus: a two-letter code without a region for languages the add-in lists, otherwise `other` or `unknown`. Neither Word label appears on other metrics, on usage events, or on traces and logs sent to Anthropic.

Script details travel on diagnostic traces. For Office.js scripts that Claude asks to run in the Excel add-in's chat, including some the user declines, a field says whether the text contains `.charts`. A failed tool call in any add-in adds, where the error reports them, the Office API error code (from a fixed list, or `other`) and whether a chart object raised it. No script or error text is held in these fields.

The fields follow the add-in's other traces to the same destination. A collector named in an administrator-managed settings document receives them on log records too, even with traces off. The `agent.tool_execution` table in the custom OpenTelemetry collector documentation lists them.